Claude Sonnet 5.5's September 24, 2026, runs were costed by Anthropic from the token counts recorded for each run. Per million tokens, input was priced at $2 USD, output at $10 USD, and cache reads (prompt tokens served from the prompt cache) at this model's current rate of $0.10 USD. The model under test was a pre-release build, and none of the attempts was answered by a fallback model. The figures appear in the Claude Platform guide "Optimizing for cost and intelligence."